Dropped turns, a stripped reminder and a timestamp added to the system prompt each invalidate later `thinking` blocks on Claude API models with preserved thinking, such as Claude Haiku 5.5, and each can be traced to an address. Removed turns appear as `messages[1..2] removed (assistant, user)`, the reminder as `messages[2] (user) content[1] (text) removed`, and the timestamp as `system[0] changed at char 53`. These are attribution lines from the Python script `prefix_diff.py`. They quote the changed content, so that output should not be shared.